Phase 1 of the Optimization Function Selection skill in Anthropic's bio-research plugin is Project Categorization, allotted 5 minutes. It tells Claude to ask three questions. First, is the primary goal to (A) understand how biology works, (B) enable new experiments or capabilities, (C) solve a practical problem, or (D) something else? Second, what would success look like in 3-5 years, in 1-2 sentences? Third, who cares if it succeeds: subfield academics, the broader scientific community, clinicians or practitioners, industry, the public or specific communities, or all of these? Claude should then help identify the right optimization function, meaning the metrics for judging the project.